**Q: My sync job joins every Claude Security document event on `memory_id`, since that's always filled in. It just choked on a delete event with a blank ID. Is the feed broken?**

The feed is behaving as designed; the assumption is what fails. In the Claude Compliance API (`GET /v1/compliance/activities`), the activity `claude_security_knowledge_document_deleted`, object `ClaudeSecurityKnowledgeDocumentDeleted`, records that a knowledge document was deleted from a Claude Security scan project. Its `memory_id` normally holds the deleted document's memory ID, such as "mem_...", but it is empty when the deletion did not return the document's ID.

The event also carries `actor`, `scan_project_id` (the scan project the document belonged to, such as "spj_...") and `workspace_id`. Handle an empty `memory_id` string as a valid case instead of treating it as malformed data.